# How to set up a Jupyter notebook for Claude on Vertex AI with Python

These steps prepare a notebook to call Claude through Google Cloud's Vertex AI platform with the Anthropic Python SDK. They follow the setup used in the Claude Academy course "Claude with Google Cloud's Vertex AI".

**Step 1: Install the SDK with Vertex AI support.** Run this magic command in a notebook cell:

```bash
%pip install "anthropic[vertex]<1"
```

The `[vertex]` part is an extra, and it brings in the components that connect the SDK to Vertex AI. The `<1` part holds the package at a version below 1.

**Step 2: Find your project ID.** Open the Google Cloud Console and look in the project selector. The client needs your actual Google Cloud project ID.

**Step 3: Create the client.** The SDK provides `AnthropicVertex`, a client class designed specifically for Vertex AI. It is created with a region and a project ID:

```python
from anthropic import AnthropicVertex

client = AnthropicVertex(region="global", project_id="your-project-id")
```

Swap the placeholder `"your-project-id"` for the ID that you found in step 2.

**Step 4: Store the model name once.** The course works with the Vertex AI model ID `claude-haiku-4-5@20251001`. Assign it to a variable:

```python
model = "claude-haiku-4-5@20251001"
```

Later cells can then refer to `model`, which saves typing the full ID again each time the notebook makes a request.